Writing a rollback plan for a genealogy research assistant, a developer assumes that family-history threads can move to the new model on Monday and back on Tuesday with nothing lost either way.

Only half of that holds. The model's reasoning travels in thinking blocks, which Messages API code sends back with later requests, and their compatibility between Claude Fable 5.1 and Claude Fable 5.2 has a direction. Going forward works: Claude Fable 5.2 reads the blocks Claude Fable 5.1 wrote, so a thread moved from `claude-fable-5-1` to `claude-fable-5-2` retains its earlier reasoning. Going back doesn't: Claude Fable 5.1 can't read blocks from Claude Fable 5.2. On a rollback, the API drops those blocks and the request still succeeds, so the plan should note that Claude Fable 5.1 resumes without the reasoning Claude Fable 5.2 produced.